A textbook editor and her authors leave notes for one another on the sheet that tracks their chapters. She wants to catch up on what has been said, start a new thread about the index, and correct a typo in a remark she left yesterday. The sheet is in Smartsheet, where the Smartsheet connector for Claude covers these exchanges with two groups of tools. Discussions are handled by `create_discussion`, `get_discussion`, `list_discussions` and `delete_discussion`. Comments are handled by `add_comment`, `update_comment` and `delete_comment`. Catching up matches `list_discussions` and `get_discussion`, the index thread matches `create_discussion`, and the typo matches `update_comment`. Among these seven tools, the only one for updating applies to comments.